**`defer_loading` doesn't need to be set to false**

`defer_loading` marks a tool that Claude should look up when tool search is on in the Claude API. Tool search is the feature that keeps tool definitions out of what Claude reads until Claude looks a tool up. The field is needed only on the tools to be deferred, written in Python as `"defer_loading": True`. Claude reads every tool without `defer_loading` in every request, so a tool that should stay loaded requires no explicit false value.